The guide skill, included with the CoDesign plugin in the Claude marketplace, looks up CE.SDK Node.js reference docs, guides and configuration pages. The material consists of prose explanations, recipes and concept docs about what the engine can do. Topics named in its description include text, fills, colors, export, video and templates.